# Worked example: checking a downloaded eligibility list file

A platform that Anthropic has approved for the Claude API's beta Eligibility Lists endpoints has downloaded the file of one version of an eligibility list. It now needs to confirm that the copy is right. The byte counts below are made up for illustration.

The platform can read the version with Get Eligibility List, which, like the download, is open only to approved platforms:

```
GET /v1/user_profiles/eligibility_lists/{eligibility_list_id}
```

The reference values are the version's `file.size_bytes` and `file.sha256`. A file's length and hash are described by the `BetaEligibilityListFile` object, which has two fields:

- `size_bytes` is a number in int32 format giving the file's length in bytes.
- `sha256` is a string giving the SHA-256 of the file's bytes, written as 64 lowercase hexadecimal characters.

**First attempt.** Suppose `file.size_bytes` is 48210 and the saved copy measures 47104 bytes. The lengths differ, so the platform downloads the file again.

**Second attempt.** The new copy measures 48210 bytes. A matching length settles only one of the two comparisons. The platform also computes the copy's SHA-256 and sets it beside `file.sha256`. Had the hashes differed, another download would be called for even with equal lengths. Here they agree, so neither comparison calls for a further download.

One detail decides what to measure. Both fields describe the file itself and not a compressed transfer of it, so the length and hash to compare are those of the file's own bytes.